Priya maintains a Model Context Protocol (MCP) server for an inventory system. It has grown to expose dozens of tools and resources, and clients receive them as one long undifferentiated list. She wonders whether anyone in the MCP community is thinking about better ways to arrange all of this.

The place to look is the MCP Progressive Disclosure Working Group. It explores how MCP primitives, meaning Tools, Resources, Prompts and Tasks, might be organized beyond the flat lists that the protocol maintains. It also studies how such organization might benefit both sides of a connection, MCP servers like Priya's and the clients that use them. She can read the group's descriptions of each organization strategy, with prior art, examples and discussion links, in its GitHub repository, modelcontextprotocol/progressive-disclosure-wg.